Tenant usage key requests (beta, Claude for Government) go to the same paths and carry the same headers as other Analytics API requests. The key is sent in `x-api-key`. This request returns each organization's estimated cost for October 2026:

```http
GET https://<claude-for-government-host>/gateway-api/v1/organizations/analytics/cost?starting_at=2026-10-01T00:00:00Z&ending_at=2026-11-01T00:00:00Z&group_by[]=organization_id
x-api-key: <your-tenant-usage-key>
anthropic-beta: analytics-usage-cost-2026-08-24
```

The tenant's full address, along with a sample curl command, is shown in the tenant admin portal under **Settings > Admin API keys**.